Two Java services at a bicycle-share company talk to Claude Managed Agents. In the newer one, a plain for-each loop reads the live events of an agent's session. A developer copies those lines into the older maintenance-scheduling service, where they don't work, and suspects a missing import.

The dependency version is the thing to check. Looping directly over a Managed Agents event stream requires Anthropic Java SDK 3.3.0 or later:

```java
try (var stream = client.beta().sessions().events().streamStreaming(session.id())) {
    for (var event : stream) {
        // handle each event
    }
}
```

If the older service is below 3.3.0, raising the version in its Maven file makes this form available, for example:

```xml
<dependency>
    <groupId>com.anthropic</groupId>
    <artifactId>anthropic-java</artifactId>
    <version>3.24.0</version>
</dependency>
```

Whatever the version, open the stream before sending the message, since earlier events are not delivered.